At the end of each month, Amara does the books for her brother's hair salon, which takes its payments with Square. She would like to ask for a summary of the salon's finances in ordinary sentences, the way she would ask a colleague.

The Square plugin in the Claude marketplace is described as working this way. Its listing says that users can "handle point-of-sale operations, generate financial reports, and manage business operations through Claude's natural language interface for streamlined commerce management." A natural language interface means that Amara states her request to Claude in everyday words.

Generating financial reports is the part that fits her month-end task, while the point-of-sale and business operations that the listing names concern the running of the salon itself. The plugin's page is claude.com/marketplace/plugins/square, where the "Add to Claude" link adds it.